**Q: Is there a separate fee for giving Claude tools through the API? My requests seem to cost more since I added them.**

The evaluation answers in the Claude Cookbook guide "Retrieval augmented generation" (July 2, 2024) describe tool use requests as priced the same way as regular Claude API requests. The higher cost comes from extra tokens. Four things add them: the `tools` parameter, the tool use content blocks, the tool result content blocks, and a special system prompt. These tokens are counted on top of the request's normal input and output tokens, and the combined count determines the total cost.